Proof that an edit to Anthropic's computer use demo works is expected to come from the running Streamlit UI, because that app inside the container is the surface being changed. The procedure has three steps: build the image, start it, and operate the interface headlessly through Playwright. Results from `pytest`, `ruff` and `pyright` are left to continuous integration and are not treated as evidence. These instructions for Claude make up the skill named `verify`, stored in the computer-use-demo directory of the claude-quickstarts GitHub repository.